**Q: How do I get the literature review stuff from the Claude Science plugin to run? Is there a special command?**

Ask for what you want in the chat. The **Claude Science** plugin, which belongs to the **Claude Science: Research and analysis** set in Claude, comes with skills, meaning instructions that Claude loads when a task needs them. You use one of them by stating the request in plain language, for example:

"Use Claude Science to review the literature on this topic."

The same plugin also runs code on your data, makes figures, reads long PDFs, downloads public datasets from Zenodo, and finds US federal funding opportunities on Grants.gov, so describe whichever job you have.